While configuring a Zoom app, a systems administrator has to decide which permissions to request so that it can read AI Companion conversation archives. She is tempted to guess one broad permission name and move on.

The Zoom plugin's AI Companion API reference, `ai-companion.md` in Anthropic's knowledge-work-plugins repository, points her elsewhere. Permissions of this kind are called scopes, and the reference notes: "Scope names are defined per operation and frequently use granular scope names." Its instruction follows directly: "Check the API Hub operation page for the exact scopes before implementation."

The endpoint table in that file gives method, path, summary and operation ID but no scope names. She therefore looks up the operation `GetAICconversationarchives`, which is `GET /aic/users/{userId}/conversation_archive`, on the Zoom API Hub and takes the exact scopes from its page before anything is built.